**Grant season at a small nonprofit**

A nonprofit's assistant has to produce a Word proposal, an Excel budget and a PowerPoint pitch for every grant. It also has to follow the organization's own scoring method for choosing which grants to pursue. Today, all of this lives in one enormous prompt.

Agent Skills on Claude Platform split it up. A skill is a reusable package of instructions, metadata and optional scripts, and Claude uses it automatically when it is relevant to the task at hand.

For the file formats, Anthropic provides pre-built Agent Skills covering PowerPoint, Excel, Word and PDF files, so the developer does not have to write those. The scoring method is specific to the nonprofit, which makes it a Custom Skill: the developer writes it and uploads it to the workspace.